**Q: As I understand it, a refused request on the Claude API still costs money because the prompt was sent. I've been budgeting for that. Is it right?**

That belief is out of date for one case. Since June 2, 2026, the Claude API doesn't bill a request that returns `stop_reason: "refusal"` when Claude generated no output. Both conditions have to hold: the stop reason is `"refusal"`, and nothing was generated.

Claude Fable 5 follows the same rule, so a request refused before any output is generated is free. Keep in mind that Claude Fable 5 also runs its safety classifiers during response generation. A refusal that arrives after some output was produced falls outside this no-charge rule.